A grant-finding tool for nonprofits lists five funder sites that its agent may use. Searches only ever surface three of them, and one announcement link fails although its address is on the list. That link forwards visitors to a different host.

Two lists can be in force in a Claude Managed Agents session: the tool's own `allowed_domains` or `blocked_domains` in `agent_toolset_20260401`, and any domain restrictions that the organization has set for the web tools (its settings are on the Console's **Capabilities** page, `https://platform.claude.com/settings/capabilities`). With organization restrictions set, `web_search` returns only results that both lists allow. `web_fetch` returns an error result for a URL that either list excludes, and the same holds for any URL a redirect leads to.

The developer compares the five sites against the organization's list, then makes sure that the redirect's destination host passes both lists.